**How do I register my own encryption key with the Claude API?**

Send a `POST` request to `/v1/organizations/external_keys`, the Create External Key endpoint. It creates a CMEK (customer-managed encryption key) external key config owned by the organization making the call. The body has one required parameter, `provider_config`, which describes your KMS key. Three more are optional: `display_name`, `geo` and `user_profile_id`. The `anthropic-version` header is accepted and optional.

```bash
curl https://api.anthropic.com/v1/organizations/external_keys \
    -H 'Content-Type: application/json' \
    -H 'anthropic-version: 2026-10-21' \
    -H "Authorization: Bearer $ANTHROPIC_API_KEY" \
    -d '{
          "provider_config": {
            "kms_arn": "arn:aws:kms:us-east-1:111122223333:key/abcd1234-5678-90ab-cdef-000011112222",
            "type": "aws"
          }
        }'
```

This request leaves out `user_profile_id`, which is correct only for your organization's own key and never for a customer's key.